**Q: I'm new to recruiting and our team tracks everything in Teamtailor. If I add the Teamtailor plugin to Claude, what kinds of things can I actually find out by asking?**

The Teamtailor plugin for Claude helps you look up three main kinds of information. First, you can ask about your open jobs. Second, you can see how candidates move through each stage of a recruitment pipeline, which is the series of steps an application passes through during hiring. Third, you can get a quick summary of an individual candidate, drawing on that person's profile, their application and their activity history. A question such as "Summarize the candidates in the interview stage" combines the pipeline view with those summaries.